To debug a problem, a contractor at a film-festival organizer wants to reuse the production credential and start a spare client on his laptop. The production deployment links claude.ai to the festival's screening-schedule MCP server.

That credential is the connect token of an MCP tunnel in Claude Enterprise, and the plan is risky. Any tunnel client that connects with this token can receive any request for the tunnel, so real requests from staff could arrive on the laptop.

An Owner creates a connect token on the tunnel's page in claude.ai: under **Connect tokens**, click **Create connect token**, enter a name, and select a lifetime under **Expires in**. The token is shown once, so the Owner copies it right away. The Owner also records when it expires, to track expiry dates.